**Q: I installed the main Anthropic C# SDK package and figured `AnthropicVertexClient` would come with it. Am I missing something?**

You're missing a package. The platform clients of the Anthropic C# SDK ship as separate NuGet packages, each with its own namespace and client class:

| Namespace | Client class |
|---|---|
| `Anthropic.Bedrock` | `AnthropicBedrockMantleClient` |
| `Anthropic.Vertex` | `AnthropicVertexClient` |
| `Anthropic.Foundry` | `AnthropicFoundryClient` |
| `Anthropic.Aws` | `AnthropicAwsClient` |

For Claude on Vertex, add the Vertex platform package and write `using Anthropic.Vertex;`. Two details are easy to miss: the Bedrock class name includes "Mantle", and `Anthropic.Aws` is a distinct namespace from `Anthropic.Bedrock`, with a different client.